Thinking is always on in Claude Opus 5.6, and code arriving from Claude Opus 5, 4.8, 4.7, 4.6, 4.5 or 4.1, or from Claude Sonnet 5.5 or 5, is told to budget for thinking tokens. Two neighboring tasks reach further and cover every starting model, Claude Opus 5.5 and Claude Sonnet 5.6 included. One is a fresh look at the instructions you send, the prompt review. The other is revisiting the output token limit on your Messages API requests.